A developer at a warehouse-inventory company uses Claude Platform on AWS and is scripting its setup. His draft creates workspaces, pulls cost figures, and invites teammates. He needs to know which steps can be automated there.

On Claude Platform on AWS, only these Admin API endpoints are available:

- **Workspaces:** create, get, list, update, and archive on `/v1/organizations/workspaces`.
- **External keys** for customer-managed encryption keys (CMEK): register, get, list, update, and delete on `/v1/organizations/external_keys`. Attaching a key to a workspace validates it.
- **Telemetry destinations.**
- **Compliance settings:** get and update on `/v1/organizations/compliance_settings`, to read and change the Compliance API setting.
- **Usage and Cost Analytics API** (beta): `/v1/organizations/analytics/usage` and `/v1/organizations/analytics/cost`.

The workspace and cost steps stay, sent to the platform's base URL with the platform's credentials. The invite step has to go, because invite endpoints aren't among those available.